**Two consumers of one resumed stream**

A streaming client usually feeds two consumers: the screen and the buffer that assembles each content block. After a pause, they need different treatment. Say a text block stopped at "An ind". The resuming request sends that block again from its start, so the screen should skip what it already showed, while the buffer takes in all deltas, repeated ones too. The marker on the repeated output is `replayed: true`, and it's meant for the display alone. It comes with Resumable Messages, in beta on the Claude API under the header `resumption-2026-10-08`.